**`InstructionsLoaded` hooks in Claude Code: no decision control**

`InstructionsLoaded` is a Claude Code hook event that fires when an instruction file such as `CLAUDE.md` or a `.claude/rules/*.md` file is loaded into context. A hook on this event can only observe. It has no decision control, so it can't stop a file from loading and can't change what gets loaded. Any JSON output fields it returns, including `systemMessage` and `continue`, are thrown away by Claude Code. The event is intended for audit logging, compliance tracking, or observability.